Marking how well a concept is understood takes repeated clicks on one button: each node's entry in the sidebar list cycles Know → Fuzzy → Unknown. Stating how two concepts relate takes a choice made first, since the user selects a type such as reads from, contains, depends on or calls and only afterwards draws the edge. Both controls are specified by the concept-map template in the playground skill, which belongs to the Playground plugin in anthropics/claude-plugins-official.